**Q: My notes say that when the desktop app signs out during Remote Control, Claude Code tells you to run /login. A colleague sees different wording. Which of us is right?**

Both, depending on the version. Before Claude Code v2.1.238, when the Claude desktop app or IDE hosting a Remote Control session signed out or switched accounts, Claude Code sent the app the `run /login` messages that it uses for a failed Remote Control login refresh. From v2.1.238, those two cases have their own lines, which begin `Remote Control stopped — the app running this session`. One says the app is signed out of Claude, and the other says it is now signed in to a different Claude account. Your notes describe the older behavior.